**Can a user get a particular shell command to skip the sandbox in a Claude Desktop Code session?**

Yes. On a machine where the sandbox runs, a command that matches `sandbox.excludedCommands` in the user's own Claude Code settings executes unsandboxed. It still passes through Claude Code's regular permission flow first, so the exclusion takes away the sandbox and leaves the permission step in place.

Administrators should keep in mind what running unsandboxed means for a shell command. It can reach hosts outside `allowedEgressHosts`, the list that defines the network sandbox. It can change files outside `allowedWorkspaceFolders`, the list that defines the filesystem sandbox, and it can read files outside the session's working directories.